**Q: I'm new to the Code Modernization plugin for Claude Code. If a module doesn't fully pass verification, do I just get a list of complaints, or does it tell me what to do?**

It tells you what to do. `/code-modernization:modernize-verify` gives each module one of three verdicts: PROVEN, PARTLY PROVEN or NOT PROVEN. A script computes the verdict and its reasons, and Claude shows those reasons word for word. For PARTLY PROVEN or NOT PROVEN, Claude is then instructed to go through the reasons in order and turn each one into a command for your next step. Depending on the reason, that can mean running the suite somewhere else and verifying again, having a person record an intended difference, getting a test to run and pass, or going back to `modernize-transform` or `modernize-uplift`.